**Two ways to cover every URL in Claude Code, one of which affects the sandbox**

When a permission rule should apply to all web fetches, Claude Code accepts two spellings, and the choice determines whether the sandbox is touched. If the rule in your settings should also be added to the sandbox's list of allowed or denied domains, use the form with a domain pattern (wildcards need v2.1.172 or later). If that list should stay as it is, write only the tool's name, which is known as a bare rule:

```text
WebFetch(domain:*)
WebFetch
```

The first line is the `domain:` form; the second is the bare `WebFetch` rule.